Guarding against a rewritten Access Transparency history on Claude Platform begins with storing each verified checkpoint, the signed statement that commits to the contents of the beta transparency log, since kept checkpoints are where the protection comes from. When a newer checkpoint arrives, first confirm that a key in Anthropic's published key fingerprints signed it, which ties it to Anthropic's log. Then confirm that it extends the stored one purely by appending, so the history already observed only grew. The proof for that second step is the consistency proof.